# Line by line: a Rust function body that tells a story as Claude writes it

Suppose a small Rust program asks Claude for a short story and should display the words while they are generated. With `client` and `params` already built, the Claude API Rust SDK needs only the following code.

```rust
use std::io::Write;

let mut stream = client.messages().create_stream(params).accumulate().await?;
while let Some(event) = stream.try_next().await? {
    if let Some(text) = event.text_delta() {
        print!("{text}");
        std::io::stdout().flush()?;
    }
}
let message = stream.final_message().await?;
println!("\n{} output tokens", message.usage.output_tokens);
```

**The import.** `std::io::Write` is brought in for the `flush()` call further down.

**The request.** `client.messages().create_stream(params)` begins a streaming request. It is the streaming counterpart of `create()`, which does not stream.

**The accumulator.** `accumulate()` sits between `create_stream(params)` and `.await`. In that position it makes the stream assemble the final message in addition to delivering events.

**The loop.** Each pass of `while let Some(event) = stream.try_next().await?` takes one event from the stream, and the loop ends when there are no more.

**The filter.** A text delta is a piece of newly generated text. `event.text_delta()` returns an `Option` that holds this piece, so the `if let Some(text)` block runs only for events that carry one.

**The display.** `print!("{text}")` writes the piece with no added newline, and `std::io::stdout().flush()?` pushes it to the screen, so the story grows as it arrives.

**The summary.** Once the loop is over, `stream.final_message().await?` hands back the complete message. Its usage data includes `message.usage.output_tokens`, which the last line prints below the story.